**Q: What can Claude do with the documents in the Claude Academy MCP chatbot? Does it get a big toolbox of file operations?**

It gets just two tools. The MCP (Model Context Protocol) server in the CLI chatbot project of the Claude Academy course "Claude with Google Cloud's Vertex AI" exposes these to Claude:

1. A tool that reads a document's contents.
2. A tool that updates a document's contents.

Those two operations back the chatbot's goal of letting users work with a collection of documents in natural language. A question about what `report.txt` says maps to the read tool, and a request to change the text of `spec.md` maps to the update tool.